A header hook (one under the `hooks` key in the frontmatter of a skill, slash command, or sub-agent) that approves and also denies or asks should be split before it is moved. With Claude Desktop 19.9903.1 or later in **Auto mode**, only its approval stops working in the header, so move only the approving part. The deny or ask part stays, because some sessions run a plugin without its `hooks` directory.